**I keep my Claude Code config in files and never touch menus. Which key gives me strict sandbox mode, and does it close off every route out of the sandbox?**

The key is `sandbox.allowUnsandboxedCommands`, and you set it to `false` in `~/.claude/settings.json`:

```json
{
  "sandbox": {
    "allowUnsandboxedCommands": false
  }
}
```

This is the settings-file way to get the **Strict sandbox mode** option found on the **Overrides** tab of `/sandbox`. It turns off unsandboxed retries, meaning Claude's requests to rerun a command outside the Bash sandbox, such as after a failure. It doesn't close every route. Commands matching `sandbox.excludedCommands` and commands you type after `!` can still run outside the sandbox. A sandbox that fails its startup check is handled by a different setting, `sandbox.failIfUnavailable`.